The mcp-builder skill's Node/TypeScript guide, in Anthropic's anthropics/skills repository, states that an MCP server implementation "MUST prioritize composability and code reuse." It lists five things to extract: reusable helper functions for operations used across multiple tools, shared API clients for HTTP requests, error handling centralized in utility functions, business logic in dedicated functions that can be composed, and shared markdown or JSON field selection and formatting. The guide covers projects already on v1 of the TypeScript SDK.